An engineering manager named Aisha is writing a short onboarding note for her team about their security testing plugin. She wants to list what it can do and give the exact command for each part, since some developers prefer commands to free-form requests.

The NightVision plugin in the Claude plugin marketplace has four core skills, and each has a slash command that invokes it directly:

```
/scan-configuration
/scan-triage
/api-discovery
/ci-cd-integration
```

In order, these call Scan Configuration, Scan Triage, API Discovery and CI/CD Integration. The first sets up DAST (Dynamic Application Security Testing) scans, the second interprets scan results, the third extracts OpenAPI specifications from source code, and the fourth generates pipeline configurations. Aisha's note also mentions the prerequisite: installing the NightVision CLI and authenticating with an API token.